Four annotations, `readOnlyHint`, `destructiveHint`, `idempotentHint` and `openWorldHint`, have to be correctly set on the tools of a Python MCP server built under Anthropic's mcp-builder skill. They go in the `annotations` argument of the `@mcp.tool` decorator, alongside a `name` argument that every tool must also provide. The Python MCP Server Implementation Guide in the anthropics/skills repository lists both checks under the heading Tool Configuration.

```python
@mcp.tool(name="slack_send_message", annotations={...})
```